# Managed settings and the five deployment decisions in Claude Code

An organization that rolls out Claude Code, Anthropic's coding tool, governs it through managed settings. These are administrator-defined values that take precedence over a developer's local configuration, apart from a few security-sensitive exceptions. They determine which tools, commands, servers, and network destinations Claude can reach. Administrators deliver them from the Claude admin console, from a mobile device management (MDM) system, or as a file on disk.

A deployment comes down to five decisions, taken in this order:

1. **API provider.** Where Claude Code authenticates and how it is billed.
2. **Settings delivery.** How managed policy reaches developer machines.
3. **Enforcement.** Which tools, commands, and integrations are allowed.
4. **Usage visibility.** How spend and adoption are tracked.
5. **Data handling.** Data retention and compliance posture.

SSO, SCIM provisioning, and seat assignment sit outside this list because they are configured at the Claude account level.

The first decision has five candidates: Claude for Teams / Enterprise, Claude Console, Amazon Bedrock, Google Cloud's Agent Platform, and Microsoft Foundry. The provider shapes billing, authentication, the compliance posture the organization inherits, and the Claude Code features its developers can use.

For the second decision, Claude Code checks four managed sources in priority order. Server-managed settings rank highest and cover all platforms. Next comes OS-level policy, a plist on macOS or the HKLM registry on Windows. The file `managed-settings.json` has medium priority and is available on all platforms. The Windows user registry under HKCU ranks lowest and exists only on Windows.